A web developer has been typing with Claude about a broken checkout page, needs to leave the desk to unpack new hardware, and wants to keep the discussion going. Later, the developer will have to share a long URL and a snippet of code, which would be miserable to spell out loud. Claude allows switching between text and voice mode, its spoken conversation feature, within the same conversation. The earlier context carries over in both directions, so nothing has to be repeated. The developer can start by typing, continue hands-free while opening boxes, return to the keyboard to enter the URL or code exactly, and then go back to speaking. This works without opening a second chat or summarizing what was already discussed.